**Test plan: negative cases for a Claude Tag API client**

This plan lists bad inputs and the status that the Claude Tag API (beta, Claude Enterprise organizations only) returns for each. Two kinds of identifier appear: IDs that the API issues, such as `slch_` for a channel, `slws_` for a workspace, `capp_` for a Claude Tag Bundle, and `btgt_` for a Bundle target, and Slack's own IDs, sent in query parameters or under `slack` in a body.

| # | Input | Expected |
| --- | --- | --- |
| 1 | An `id` that isn't valid for its kind | `400` |
| 2 | Valid `slch_` or `slws_` ID naming none of our channels or workspaces | `404` |
| 3 | Valid `capp_` ID that doesn't exist or is another organization's | `404` |
| 4 | Case 3 in a well-formed request that has other errors too | `404` |
| 5 | `btgt_` ID from a different Bundle | `404` |
| 6 | `btgt_` ID that was detached | `404` |
| 7 | `btgt_` ID whose channel or workspace is no longer set up in Claude Tag | `404` |
| 8 | Credential or domain entry that the path's Bundle doesn't hold | `404` |
| 9 | `slch_` value in the `slack_channel_id` query parameter | `400` |
| 10 | Slack ID with a lowercase letter or hyphen after its first letter | `400` |
| 11 | Slack ID of 33 characters (the maximum is 32) | `400` |

**Precondition.** Start with one request that is known to succeed. If `anthropic-beta: experimental-claude-tag-2026-10-21` is absent, every request returns `404`, and cases 2 through 8 would pass for the wrong reason.